**What does "free win" mean in Claude cost tuning? Nothing is free.**

The term means that spend drops while output quality stays the same. Picture a frontier where extra cost buys extra intelligence. Free wins move a workload toward that frontier without trading anything along it. The Claude Platform has four: prompt caching, token hygiene (trimming unneeded tokens), a prompt audit against the model you are running, and batch processing. Your suspicion does fit batch processing, which gives 50% off in exchange for latency. Use it only for work that can wait up to 24 hours, such as a weekly report, and keep anything that a person is waiting on out of it.